**Prompt review: a debrief request for Claude Cowork**

A recruiter submitted this draft for turning interviewer scorecards into a debrief brief in Claude Cowork:

```
Summarize the scorecards and tell me if we should hire.
```

**Comment 1: remove the hiring question.** Claude does not make hiring decisions. The brief arranges the evidence and the panel decides, so the prompt should say what not to do.

**Comment 2: name the contents and ask for weighting.** List what the brief must cover. Include the wording "strong versus anecdotal", which makes the brief give a theme found across several scorecards a different weight from a single interviewer's passing remark.

**Comment 3: supply the files.** Place the scorecard export (or pasted feedback), the role's competency rubric and the interview plan in a single folder on your machine, and point Cowork at it. Cowork reads from this working folder and saves the brief there.

**Comment 4: show the format you want.** If you have an example you like, drop it into the folder. Cowork matches its structure and voice.

**Comment 5: ask for uncertainty to be marked.** Adding "flag anything you're not confident about" tells you where to look first when you review the draft.

The revision is Claude Academy's suggested prompt with the uncertainty request appended:

```
Synthesize the interviewer scorecards into the debrief brief: where the panel converged, where they split, which signals are strong versus anecdotal, which competencies weren't covered, and the three questions to resolve in the debrief. Do not recommend hire or no-hire; that decision belongs to the panel. Flag anything you're not confident about.
```